"Reasoning lost by routing" is a standalone section in a Claude API preserved-thinking migration report. It covers conversations marked `model_binding_mismatch`, which were sent to a model that cannot read their earlier `thinking` blocks. On preserved-thinking models such as Claude Fable 5.2, a block's `signature` records the model that produced it, and a model check, separate from the check on conversation content, decides whether the current model can read the block. The section lists the turns affected and the routing decision recommended.